On the Free plan, with the HIPAA-ready configuration, with a payment past due, or after the owner has left the organization, one action leaves a design system unable to move again from standalone Claude Design. The same holds when Artifacts, Design systems, or Claude Design is off for the organization or the owner's role, or when a non-owner would do it; admins and the Primary Owner can delete but can't move it. The action is deleting the moved design system's artifact in Claude, which also erases its link, version history, comments, and changes or sharing made there.